**Does a portal-created internal organization share our existing credits?**

*I created our staff org in the Verification Portal for Enterprise Frontier Safeguards. Since it's linked to our customer org, I'm assuming it can send Claude requests on that org's credits. We use US-only inference too, if that matters.*

That assumption doesn't hold. An internal organization created in the portal for Enterprise Frontier Safeguards (EFS, in beta) needs its own credits or a contract before it can send requests.

US-only inference does matter. Since you use it, go through each workspace in the new internal organization and confirm that it has the US-only inference setting before you send any requests.